An embedded engineer works in a firmware repository that holds a separate driver repository in a subfolder. He has a worktree of the driver repository checked out and wonders whether Claude can start work there directly. In Claude Code, the `EnterWorktree` tool takes a `path` to move into an existing git worktree, and on the first entry that path isn't limited to the outer repository. It can point at a worktree of the current repository or, when the repository contains other repositories, at a worktree of one nested inside it.

His team also uses a self-hosted environment, and there the answer can differ. From Claude Code v2.1.352 onward, a self-hosted environment is able to refuse a nested repository, so the request that works elsewhere may be turned down in that setting.